The other speaker should hear two facts from the phone's user before Claude begins translating a face-to-face conversation. One is that the translator is an AI. The other is that a text version of what they say will be stored in the user's chats. Sharing this comes before putting the phone between both people and tapping "Start," and it is part of setting up live translation, which Pro, Max, and Ultra plans have in beta in Claude for Android and Claude for iOS (iPhone only).